Colin supports the Windows laptops at an engineering firm. The endpoint security tool on those machines gates `powershell.exe`, and developers complained that it popped up a prompt whenever they launched Claude Code.

Updating Claude Code is the fix. Earlier versions spawned PowerShell at Windows startup to read process creation times. Claude Code 2.1.221 (August 4, 2026) changed this to read them via a native kernel32 call instead, so endpoint security tools that gate `powershell.exe` no longer prompt for it.

Colin asks an affected developer to run:

```
claude --version
```

A number below 2.1.221 explains the prompt, and moving to 2.1.221 or later brings in the kernel32 call. The change concerned how startup reads process creation times.